**The Permissions tab shows the scope, but the request is refused**

*The Console says the scope is on. I changed it about a minute ago. My pushed authorization request still fails with `invalid_scope`. Which one is wrong?*

Probably neither. For a Linked billing app on Claude Platform OAuth (beta), `auth.claude.com` refuses a pushed authorization request with `invalid_scope` when it asks for a scope that the app doesn't have. It gives the same refusal to a request sent in the few minutes after you change the app's scopes, before the change reaches it.

Your edit is a minute old, so wait and send the request again. If the refusal continues after several minutes, compare the scopes that you request with those turned on in the **Permissions** tab.